Heavy users of Claude can reach an individual limit early in the month while colleagues leave part of their budget unspent. Claude Enterprise makes that outcome less likely by letting a whole group draw on a single monthly budget that its members share. The feature is called pooled group budgets, and Anthropic announced its general availability on October 28, 2026.